Compaction, available in beta on the Claude API, does more than prevent a conversation from overflowing the context window. Replacing older turns with a summary that Claude writes on the server also holds the active context to a small size. That second effect matters because response quality degrades as a conversation grows. Both beta kinds, on demand and at a token threshold, work by this replacement.